A tester named Luis presses Stop on a bulk image-resize job, the app immediately shows "Stopped", and yet new images keep landing in the output folder. The app's Model Context Protocol (MCP) client had taken the server's successful reply as proof that the work had ended.

In the MCP Tasks Extension (SEP-2663, created 2026-04-27), a task is a `tools/call` that runs asynchronously and is tracked by polling. A server may record a `tasks/cancel` request and acknowledge it before the worker has actually transitioned the task. The acknowledgment is therefore not strongly consistent, and a client must not read it that way.

The fix Luis files is to show that the stop was requested, then call `tasks/get` and display the status it reports. SEP-2663 has Final status and is preserved as a historical record; the current MCP specification is authoritative.